**Q: I'm writing a client for the cookbook's hosted research agent and expected one JSON response back. What does it really send, and how do I know it's finished?**

You get an event stream, not a single JSON document. The server in the Claude Cookbook's "Hosting your agent" notebook sends every Claude Agent SDK message (the agent is written in Python) as `event: message` with a JSON `data:` payload. A system `init` message comes first. Assistant messages follow, carrying thinking, tool calls such as `WebSearch`, and text. A result message ends the turn. Abbreviated:

```text
event: message
data: {"subtype": "init", ...}

event: message
data: {"content": [...], "model": "claude-sonnet-4-6", ...}

event: message
data: {"subtype": "success", ...}

event: done
data:
```

The stream is complete when `event: done` arrives. Its `data:` line is empty, so there is no JSON to parse there.